**Per-message effort after on-demand compaction**

Per-message effort is an effort level set by a `role: "system"` message in the middle of a Claude conversation. It isn't carried over when that message falls inside the range summarized by on-demand compaction, the Messages API beta (header `compact-2026-09-04`) that replaces messages with a signed `compaction` block. Until a later message sets a level, turns run at the request's top-level `output_config.effort`. If the request doesn't set `output_config.effort`, the model's default applies.